**Q: I'm new to all this. If I add Funnel to Claude, what sort of thing would I actually type?**

You would ask ordinary questions about your marketing. Funnel's listing in the Claude marketplace offers three examples:

- "Compare my spend, CPA, ROAS, and revenue across all my marketing channels in the last 6 months"
- "How am I pacing towards my budget and revenue target?"
- "Which campaigns generated the most HubSpot pipeline?"

In the first example, CPA stands for cost per acquisition and ROAS for return on ad spend. The three examples cover a comparison across channels, progress against targets, and a ranking of campaigns by HubSpot pipeline. According to the listing, you "get the answers right where you do your work."